**Type, scope and version of `deniedModels`**

In Claude Code, `deniedModels` takes an array whose entries are model aliases or model IDs, and each entry names something to block. The key is unset by default, which means that no model is blocked. Its scope is Managed, meaning only the settings an organization deploys. Placed in user, project or local settings, or passed through the `--settings` flag, the key is ignored and Claude Code shows a warning. It requires Claude Code v2.1.283 or later.